**Q: I tried adding my MCP server with `--web` and got `claude.ai connectors connect from Anthropic's servers`. What now?**

Add that server to your Claude Code configuration rather than to your claude.ai account. The message comes from `claude mcp add --web`, which creates a connector, meaning a remote MCP server registered on your claude.ai account. The command stops at this message, so it doesn't go on to the claude.ai step.

The fix is to leave out `--web` and use `claude mcp add --transport http`. That form writes the server into your Claude Code configuration, and it is also the one that lets you set a scope, headers, or OAuth options if the server needs them.